Sometimes members of a Claude organization want copies of their own chats, and exporting the entire organization would be more than the request calls for. An Owner or a Primary Owner can let users handle this themselves. The control sits in the "Data management" section, and the option to switch on is named "Allow members to export their own data."